On a construction-bidding platform, an estimator must sign off on certain agent actions and often takes ten minutes to respond. Meanwhile the Rust service shows no other activity, and further calls queue up. Its Managed Agents (beta) event loop asks for approval right inside the `match` on `stream.try_next()`:

```rust
Event::AgentToolUse(call) if call.evaluated_permission == Some(Permission::Ask) => {
    confirm(&call.id, approve(&call.name, &call.input)).await?;
}
```

Here `approve` is the app's own sign-off step and `confirm` sends the decision to the session. Written inline, the loop answers one call at a time and reads nothing until that arm finishes. The same holds for custom tools, the ones that your own code executes.

Move slow approvals and slow tools into `tokio::spawn`, or `spawn_blocking` for blocking code, so the loop returns to reading events. The client rules for Managed Agents async tools apply as well.